An insurance firm's data engineer, Helen, works with Claude through the company's AWS setup. A colleague queued a large group of document-tagging requests and handed her its ID. Helen has AWS credentials in her shell and needs the output.

On Claude Platform on AWS, the Retrieve Message Batch results endpoint streams the results of a Message Batch, the submitted group of requests, as a `.jsonl` file. The curl call is:

```bash
curl https://aws-external-anthropic.$AWS_REGION.api.aws/v1/messages/batches/$MESSAGE_BATCH_ID/results \
    -H 'anthropic-version: 2026-10-21' \
    --aws-sigv4 "aws:amz:$AWS_REGION:aws-external-anthropic" \
    --user "$AWS_ACCESS_KEY_ID:$AWS_SECRET_ACCESS_KEY" \
    -H "x-amz-security-token: $AWS_SESSION_TOKEN" \
    -H "anthropic-workspace-id: $ANTHROPIC_AWS_WORKSPACE_ID"
```

The region appears twice, in the hostname and in the signing string. Helen fills in the batch ID, her access key pair, the session token and the workspace ID. Each returned line holds one request's result, in no guaranteed order, so she matches lines to documents by `custom_id`.